A shift supervisor wants to know where in the short morning message he should look for hazards.

In Claude for Manufacturing, the short summary of a whole report whose page was written has six items, in order:

1. Safety, one line per item: a safety-flagged record, a record under "Blocked — safety status unknown", or "Safety status: not assessed". Lockout lines come first, in full, and do not count toward the word limit.
2. Site, production day and freshness state (data complete, or the gap).
3. The headline: good output against plan, and OEE (overall equipment effectiveness) or why it is not computed.
4. Up to three exceptions, one line each.
5. Decisions waiting today, or "No decisions waiting today."
6. The full page's URL or file path.

Each item is one sentence, so he finds hazards at the very top.